**Q: Does the `antwork-growth` agent look at channels I'm not on yet, or only the ones I've connected?**

It looks at both. In the audit run by the Antwork social-media plugin for Claude, `antwork-growth` is the read-only analysis agent that owns the Platform Coverage & Growth dimension. On the connected side, it covers which platforms are connected and healthy. It also covers missing high-value channels, which addresses the networks you have not added. Campaign usage and repurposing are part of the same dimension, according to the agent's description in the Antwork listing.